The Dart MCP Server is one of the components included in the Dart and Flutter plugin for Claude, the official Claude plugin for Dart and Flutter. It runs on the user's own computer, and the plugin's marketplace listing marks it with the words "Runs on your computer". The plugin installs it alongside a set of Flutter/Dart Skills.